**Authentication for federation endpoints (Anthropic beta Organization API)**

The federation issuer, federation rule and federation rule workspace endpoints of Anthropic's beta Organization API require an OAuth access token with the `org:admin` scope. Admin API keys are not accepted for them. The requirement covers requests under these paths:

```
/v1/organizations/federation_issuers
/v1/organizations/federation_rules
/v1/organizations/federation_rules/{federation_rule_id}/workspaces
```